RPM and TPM are the two measures used by Claude API rate limits. RPM stands for requests per minute and TPM stands for tokens per minute, and a rate limit sets the maximum for each. Every usage tier, the level that an organization is assigned to automatically, includes rate limits alongside its spend limits, which cap monthly cost instead.